Akosua's research lab keeps experiment results in Cloud Storage behind a service perimeter. She wants Claude to read them from the team's Slack channel, with as little extra reach as possible.

Using a Claude Tag Google Cloud identity connection, she adds a VPC Service Controls ingress rule for the API that Claude calls, here `storage.googleapis.com`, to the perimeter around the project holding the bucket. The identity to allow is the service account, or the federated identity if the connection names no service account. This rule lets the identity call that API in the project, while its IAM roles continue to decide what it can read or change. To allow less, she can limit the rule to specific methods where Google supports method restrictions.

She should also know that the rule admits the identity from any network. Someone who steals the identity's credentials isn't stopped by the perimeter.